After a morning spent on one client's termination question, a small-firm associate needs to pick up a different client's renewal. In the employment-legal plugin from Anthropic's claude-for-legal repository, each engagement has its own matter folder, named by a lowercase, hyphenated slug, and one matter is active at a time. The associate runs:

```
/employment-legal:matter-workspace switch zenith-renewal
```

The matter-workspace skill gives Claude three steps. First, confirm that `matters/<slug>/matter.md` exists, and if it doesn't, offer `/employment-legal:matter-workspace new <slug>` instead. Second, edit the `Active matter:` line in the practice-level CLAUDE.md so that it reads `Active matter: <slug>`. That line is the single source of truth, and no separate state file exists. Third, show the matter.md summary so the associate can confirm that this is the right matter.